**Bringing a self-hosted sandbox worker setup to your own server**

A team that already runs workers for self-hosted sandboxes can run them the same way against a self-hosted Claude Managed Agents server. The `ant beta:worker` commands carry over, and SDK workers are supported too. One deployment pattern has to be left behind: workers that start when an incoming notification fires. Those are webhook-triggered workers, and they can't operate here because a self-hosted server sends no webhooks at all.